**Which kind of AWS account is this?** is the question that Anthropic's Verification Portal asks after you enter an AWS account's 12-digit ID to link it. The portal then shows a setup for an AWS account admin to run in that account. The setup gives Anthropic a role called `AnthropicVerification`, and reading its own definition is that role's sole permission. If the admin is a colleague, click **Or use the AWS CLI** to display commands that you can send.